A data engineer runs long jobs on Claude Fable 5.1 and spends much of each afternoon waiting for the text to finish arriving. She wonders whether a newer model would shorten the wait.

Claude Fable 5.2 is the model to try. According to Anthropic, Fable 5.2 generates output up to 30% faster than Claude Fable 5.1. The wording matters in two ways. The figure concerns how quickly output is generated, and "up to" makes 30% the upper end of the claim, so she should not count on that gain for every job. The faster model is also the cheaper one, at $8 per million input tokens and $40 per million output tokens against $10 and $50 for Fable 5.1. To test it on her own jobs, she sets the model in her API calls to `claude-fable-5-2`.